The monthly API credits included with Claude's Max, Ultra, and Team plans are claimed by linking a Claude Console organization. Where that is done depends on the plan. Subscribers on Max or Ultra make the link in Settings > Billing, and on the Team plan it is made in Organization settings > Billing. Anthropic described these steps on October 7, 2026.